Mei is setting up permissions for an app that will list alert settings and update auto receptionists in Zoom Phone. She hoped to find one permission name covering everything and copy it into her configuration.

The Zoom Phone API does not work that way, according to the Phone reference in the Zoom plugin, a partner-built Claude plugin in anthropics/knowledge-work-plugins. Scope names, the permissions a call requires, are defined per operation and frequently use granular names. The reference's tables give method, path, summary and operation ID, but not scopes. It says to check the API Hub operation page for the exact scopes before implementation.

Mei therefore finds her operations in the tables, `ListAlertSettingsWithPagingQuery` and `updateAutoReceptionist`, and looks up each one's page on Zoom's API Hub before she writes the code.